**Question:** I've done a lot of RNA-seq work, so I assumed that choosing peaks for an ATAC model is just as settled as feature selection is there, with one standard method. Is it?

**Answer:** Not according to the PeakVI reference in the scvi-tools skill of Anthropic's Bio-Research plugin, which says that peak selection for ATAC is less established than for RNA-seq. It offers three options ahead of training PeakVI, the scvi-tools model for single-cell ATAC-seq. The first keeps the top 50,000 most accessible peaks:

```python
peak_accessibility = np.array(adata.X.sum(axis=0)).flatten()
top_peaks = np.argsort(peak_accessibility)[-50000:]  # Top 50k peaks
adata = adata[:, top_peaks].copy()
```

The second keeps high-variance peaks, which it calls the most informative for clustering, using scikit-learn:

```python
from sklearn.feature_selection import VarianceThreshold

selector = VarianceThreshold(threshold=0.05)
selector.fit(adata.X)
adata = adata[:, selector.get_support()].copy()
```

The third keeps peaks within promoter regions or gene bodies, and it requires peak annotation.